**Q: Is `ankra-app-integrations` in the Ankra plugin for Claude the skill that spins up a new database or registry for my app?**

A: No, its purpose is connecting to what is already there. The `ankra-app-integrations` skill connects an application to services and secrets that already exist in an Ankra organisation. The Ankra plugin's marketplace listing gives several examples of such services: an LLM gateway such as LiteLLM or vLLM, a container registry such as Harbor, a database, or an object store. If your organisation already has a database in Ankra and your application needs to reach it, this is the skill for that job.